DejaVu Sans for body text and DejaVu Sans Bold for headers is the font pairing that Anthropic's theme-factory skill assigns to its Ocean Depths theme. The theme, described in its file as professional, calming and maritime, lists only those two typography entries. It is published in the anthropics/skills repository on GitHub, which contains Anthropic's implementation of skills, the folders of instructions, scripts and resources that Claude loads for specialized tasks.